**How to prepare an AWS KMS key for a Workspace on Claude Platform on AWS**

The Anthropic Terraform provider's documentation for the `anthropic_workspaces` data source sets out what a customer-managed encryption key (CMEK) needs on Claude Platform on AWS. Two Workspace attributes are involved: `compartment_id`, which identifies the encryption compartment, and `external_key_id`, which refers to the attached key.

1. **Check the key type and Region.** The organization's own key must be a single-Region key in the same Region as the Workspace.

2. **Check the account.** A key outside the Workspace's AWS account can be attached only by updating an active Workspace.

3. **Update the key policy first.** For organizations elsewhere, the key configuration in the CMEK integration guide includes a separate value used during key validation. Claude Platform on AWS has no such value, and the organization's own key is validated against the Workspace's own `compartment_id`. If the key policy uses the compartment condition, add that value before attaching the key.

4. **Use the ARN.** On this platform, the `external_key_id` value for an AWS KMS key is the key's ARN.

5. **Read the response.** Validation against the Workspace happens at attachment, so a key-policy problem comes back as an error on that request.

6. **Treat the attachment as permanent.** `external_key_id` is write-once, and a key attached to a Workspace cannot be detached or replaced. To rotate key material later, rotate the underlying key on the cloud KMS, which leaves `external_key_id` unchanged.